A technical accounting manager likes the idea of Claude handling contract intake but hesitates. She doesn't want software deciding how an odd deal is treated, and she wonders whose idea of "normal" it would apply.

Both concerns are handled by how contract to ledger extraction is set up in Claude Cowork. The prompt asks Claude to "flag any that don't match a standard pattern for my review before booking." Asking for exceptions keeps the accounting judgment with her: standard deals flow through, and unusual ones stop at her desk. The definition is hers as well. "Standard pattern" means whatever the ASC 606 policy memo in the working folder says it means, so she places that memo, such as `asc606-policy.md`, beside the executed contracts and the intake template. Claude writes the exception list back to the same folder for her review.